While pointing a workspace at the company's bucket, an engineer at a code review tool vendor sees a second storage setting on the Claude Console's Data retention page and wonders whether to leave it empty.

The setting is **Safety Case and Transcript storage**, part of customer-owned storage in Enterprise Frontier Safeguards (EFS, in beta). It sits alongside **Sealed Safety Data storage**, and the answer depends on the platform. On Claude Platform on AWS, select the bucket under both settings. On Claude Platform, the second one is optional.

Skipping it has a consequence. With EFS, your own team reviews the workspace's Safety Cases, and with no bucket under this setting the team gets them only if the organization has access to the Safety Cases API. On Claude Platform, the engineer can select the bucket there if it can receive Transcripts and Safety Cases.